When a file in the `examples/` directory of anthropics/anthropic-sdk-typescript imports the Anthropic SDK for TypeScript, it does so by package name, and the import resolves to the built output. That output must exist before the example starts. The order for a contributor is therefore to build first and run second, and the build command is `pnpm build`:

```sh
$ pnpm build
$ node examples/<your-example>.ts
```